The `/summarize` slash command in the research-agent demo of Anthropic's anthropics/claude-agent-sdk-demos repository asks Claude to open its summary of the research notes with an Executive Overview. This part is one paragraph long and has to cover three things: what was researched, the key findings at a glance, and the bottom-line takeaway.